**Q: What does Claude Science actually do for a researcher?**

Anthropic's June 30, 2026 announcement of the beta names three things. First, Claude Science integrates the tools and packages that researchers use most, bringing them together in one app. Second, the artifacts it produces are auditable. Third, it gives flexible access to computing resources; for large analyses, that means jobs go to compute the lab already uses. Anthropic calls the app a workbench for scientists and describes it as an app for research work.